A house cleaner has a question about her immigration situation and wonders whether an app on her phone will try to answer it as a lawyer would. If she uses Ask Aya, the AI support tool that the National Domestic Workers Alliance (NDWA) built on Claude, the design is meant to steer her elsewhere. Laura Liibbe, NDWA's senior director of product, said the organization makes sure Ask Aya is not giving significant input when someone might need an attorney. On immigration in particular, she said: "we've carefully guard-railed what Ask Aya answers and instead refer people to human entities we trust." Guard-railing here means limiting what the tool will respond to. For the cleaner, this means that on such questions Ask Aya is set up to point her toward people NDWA trusts, and not to stand in for legal counsel.